**How does Claude learn which tabs exist after each step? I never wrote any text describing them.**

The SDK does it for you from your driver's state report. In the beta browser toolset of the Python and TypeScript SDKs, your driver reports state through `_browser_state` (`browserState` in TypeScript), and every successful result ends with a `browser_state` block built from that report.

For the four tab members, `new_tab`, `switch_tab`, `list_tabs` and `close_tab`, the block is the entire result, and Claude reads no other text or confirmation. Failures work differently: an error result comes without a `browser_state` block, so Claude reads the error with no tab state attached.